Priya runs the IT team at a logistics company on Claude Enterprise. Her staff use Claude in Slack through Claude Tag, and she wonders whether its settings can be managed by a script that her team writes and reviews.

They can. On October 23, 2026, Anthropic announced the Claude Tag API, which lets organizations manage Claude Tag's Slack settings from code. The announcement was aimed at IT teams and admins like Priya's, and the API was released in beta for Claude Enterprise accounts.

To begin, the organization's Primary Owner creates an Admin API key in claude.ai with the `read:claude_tag` or `write:claude_tag` scope. Priya's scripts then call the `/v1/organizations/claude_tag/` endpoints with the `experimental-claude-tag-2026-10-21` header. She should plan around the beta status when deciding how much of her process depends on it.